**I'm listing my Claude API agent's capabilities: search files, delete old records, message teammates, call a partner's API. What test tells me which ones deserve special handling?**

Ask how easily each action can be undone. Reversibility is a useful criterion for security boundaries, and three items on your list are hard to reverse: deleting data, sending messages and making external API calls. Those are natural candidates for dedicated tools, meaning action-specific tools with typed arguments that your harness can gate behind user confirmation. The form of the call matters here. A `send_email` tool is easy to gate, whereas `bash -c "curl -X POST ..."` is not, because bash gives the harness only an opaque command string.